# Interface spec: a session viewer panel for Claude Managed Agents

This spec describes a panel that displays a multiagent session (beta header `managed-agents-2026-04-01`). A coordinator agent delegates to subagents, and each agent runs in its own thread, returned by the API as a `SessionThread`.

**Status badges.** Provide four, matching the thread `status` values: `running`, `idle`, `rescheduling` and `terminated`. The header badge shows `session.status`, which aggregates the thread statuses. One `running` thread is enough to make it `running`, even when every other row is idle.

**Agent column.** Render according to the shape of `agent`:

- An ordinary thread carries a resolved snapshot of its agent's config (`id`, `name`, `model`, `system`, `tools`, `skills`, `mcp_servers`, `version`). Show name, model and version.
- An advisor thread carries `{"type": "advisor", "model": ...}` and nothing more. Show a fixed label and the model, since no name is available.
- A thread whose agent was defined by a workflow or by the coordinator carries the `inline` form. It is the session agent's config without `id`, `version` or `multiagent`, with its own `name`, `description` and `system`. Show name and description, and leave version blank.

**Activity feed.** The main feed comes from the session-level stream, called the primary thread. It contains the coordinator's trace, thread status transitions and cross-thread messages, and it omits some subagent tool calls. Selecting a row loads that subagent's own events from `GET /v1/sessions/{sid}/threads/{tid}/events`.

**Workflow labels.** The server cuts dynamic workflow run names and phase names at 64 characters and their descriptions at 256, so the layout never needs room for longer text.